To deliver events to a Managed Agents session, an application makes a POST request to `/v1/sessions/{session_id}/events`. In the Anthropic TypeScript SDK, where Managed Agents sessions are part of the beta namespace, that request yields a `BetaManagedAgentsSendSessionEvents` value. The method behind it is named `send`, it sits under `client.beta.sessions.events`, and it expects the session's ID before the request parameters.

```
// POST /v1/sessions/{session_id}/events
client.beta.sessions.events.send(sessionID, { ...params })
```